`results` is the list of rows inside each time bucket returned by `GET /v1/organizations/analytics/cost_report`, the legacy cost report for Claude Enterprise plans (scope `read:analytics`). It takes one of three shapes. A bucket with no data has an empty list. Without the `group_by[]` query parameter, the list holds one combined row. With `group_by[]`, it holds one row per group, limited to the bucket's top 100 groups. Groups past that cap have no row, and no remainder row accounts for them.